**Q: To save time, I planned to edit the `values.yaml` from our running Claude Enterprise MCP tunnel stack and install again from the same folder under the same name. The old one should keep running. Fine?**

A: No, change both parts of that plan. Reusing an existing install's name can replace the running stack, so leave that install as it is and give the new one another name that contains `mcp-tunnel`. Use the new name in every step and command for that install, including as the namespace.

For the files, work in a new directory and create the new `values.yaml` there, so that the existing Helm install keeps its own. If the new install serves the same tunnel, carry over the ID, domain, and routes, and set a `gateway.replicaCount` that keeps all installs at three tunnel clients at most.